A novelist on deadline keeps picking up her phone and losing an hour. She has no child's device to manage; the phone she wants to cut down is her own, or perhaps the old one sitting in her desk drawer. The Tinyphone plugin in the Claude marketplace includes a skill for this case, `tinyphone-focus-phone`. According to the listing, it covers using your own iPhone, or an old one from a drawer, as a phone with fewer apps through Tinyphone. It names three options: Essentials, Dumbphone or iPod. It also covers "another mode for a while when you need it," so she can switch temporarily on a day that calls for it. One phone is free, and she needs Tinyphone for Mac on macOS 27.